Port `1` on loopback remains closed to sandboxed commands on Windows even when the rest of loopback is open, and the reason is that the sandbox uses it to check its own network fence. Opening loopback also does nothing for other addresses: a connection to the machine's own LAN address, or to any other non-loopback address, is still blocked. Both limits apply to the open loopback mode of Anthropic Sandbox Runtime (srt) on Windows, which is in alpha.